# Questions and answers: Claude Code hooks and MCP servers

Claude Code hooks are shell commands that run on lifecycle events, and the `matcher` field decides which occurrences trigger them.

**How are MCP tools named for matching?**
The form is `mcp__<server>__<tool>`, where `<server>` is the MCP server name and `<tool>` is the tool it provides. Two examples are `mcp__filesystem__read_file` and `mcp__github__search_repositories`.

**Does that form change when a plugin bundles the server?**
Yes. The server segment becomes scoped, which gives names like `mcp__plugin_my-plugin_db__query`.

**Can one matcher cover many MCP tools?**
A regular expression can. `mcp__github__.*` targets all tools from a single server, and `mcp__.*__write.*` reaches across servers.

**Do `Elicitation` hooks use those tool names too?**
No. `Elicitation` and `ElicitationResult` filter on the MCP server name, so the matcher values are the names of the MCP servers you configured.

**What about a hook for one of my skills or commands?**
That is `UserPromptExpansion`, whose matcher filters on command name, meaning your skill or command names.

**Which event matches `elicitation_dialog`?**
`Notification`, which filters on notification type. Four of its types relate to elicitation: `elicitation_dialog`, `elicitation_url_dialog`, `elicitation_complete` and `elicitation_response`. The others are `permission_prompt`, `idle_prompt`, `auth_success`, `auth_storage_failure`, `agent_needs_input`, `agent_completed`, `quota_auto_resume_fired`, `quota_auto_resume_stale`, `quota_auto_resume_disabled` and `plugin_notification`.